Dozens of high-value operational processes in retail and consumer packaged goods have never had a proper "system of action," according to one executive at a company building AI agents for that industry. The claim comes from Marek Paris, co-founder and CPTO of Duvo, quoted in an Anthropic customer case study. His company, a startup built entirely on Claude, sends agents through the systems that operations teams already use, including SAP, supplier portals and email.